**Troubleshooting: failed calls to List Plugin Installation Settings**

These checks apply to `GET /v1/organizations/plugins/{plugin_id}/installation_settings`, the Plugins API endpoint that lists which members an organization-owned Plugin is for.

**First check: does the organization have the Plugins API?** It is offered to Claude Enterprise organizations alone. A Claude Platform (Claude Console) organization is excluded, and so is any organization with HIPAA readiness enabled.

**Symptom: 404 for a Plugin you know exists.** Find out who owns it. Member-owned Plugins have shares in place of installation settings, and this path answers 404 for them. Only organization-owned Plugins have settings to list.

**Symptom: 400 after adding `organization_id`.** This query parameter names the organization to read, and it accepts two formats: the organization's UUID or its ID prefixed with `org_`. A value in any other form is rejected with a 400.

**Symptom: 404 after adding `organization_id`.** The value is well formed, but the organization cannot be read. There are three causes to consider:

- The key was created for all of a parent organization's linked organizations, and the organization named is not a child of that parent.
- The organization named is one where the Plugins API is not available.
- The key may read only its own organization, and the ID belongs to a different one.

**Also check the headers.** Leaving out `anthropic-beta: ce-plugins-2026-09-01` is not a mistake, since that header is optional. A request sent without it does need `anthropic-version`, for example `anthropic-version: 2026-10-21`. If neither header is present, add one of them.